**Limiting a custom connection to certain paths**

An allow rule that covers an entire host can be broader than needed. On October 5, 2026, Claude Tag gained a way to narrow such a rule to specific paths, as part of the Claude Code 2.1.290 release. The narrowing is set while creating a custom connection in an access bundle, through an optional field called Path prefixes.